Tunde reviews code at a software consultancy. A colleague's token endpoint verifies that a token was signed by Anthropic, then issues access to the client-billing API. Tunde wonders whether a valid signature proves the request came from their own company.

It doesn't. With a Claude Tag authorization server connection, every organization's identity tokens come from the same issuer, so the server must also make the subject check. At minimum, it rejects every token whose `sub` doesn't start with the organization's **Subject prefix**:

```text
wimse://identity.anthropic.com/org/<your organization ID>/agent/
```

An equivalent approach pins `iss` and rejects every token whose `tenant` claim isn't the organization ID.

Nothing tests this for them. The console's connection check, the probe it runs when a gateway is connected, doesn't run for token endpoints, so Tunde's team has to confirm the behavior themselves.